The summary shown for a recipe-scaling skill in Leila's internal dashboard is out of date. She builds software for a chain of bakeries, and she has been looking for a form field that would let her send a new summary along with her next upload to the Claude API.

The Create Skill Version endpoint (`POST /v1/skills/{skill_id}/versions`) lists only `files[]` as its body parameter. The `description` field of the returned `SkillVersion` object is extracted from the SKILL.md file in the skill upload. To change the summary, Leila edits the description in SKILL.md, keeps that file at the root of the skill's top-level directory, and uploads the files as a new version. Her dashboard then reads `description` from the response to display the new wording.